**Q: Nobody here has a Compliance Access Key yet, but I can make Admin API keys. Is that enough for reading Access Transparency events?**

Yes, provided you do things in the right order. Access Transparency events (`anthropic_access` activities, which log views of your covered content by Anthropic personnel) live in the Compliance API Activity Feed, and that feed accepts either a Compliance Access Key or an Admin API key.

1. Turn on the Compliance API.
2. Create the Admin API key after that.
3. Read the Activity Feed with the new key.

An Admin API key that was created before the Compliance API was turned on can't read the feed, so reusing an older one won't work.